Sixty-four characters is the longest a tool name can be on a Model Context Protocol (MCP) server listed in Anthropic's directories for Claude, so a name of 65 characters is out of compliance. A developer preparing a server also supplies every annotation that applies to each tool, with `title`, `readOnlyHint`, and `destructiveHint` singled out by name. The length limit and the annotation requirement both come from the Anthropic Software Directory Policy.